An e-discovery vendor's document-sorting agent, built on Claude Managed Agents, was reported for possible misuse. The developer has the session's ID and intends to skim only the last few steps before answering.

That shortcut is too narrow for a Safety Case, the report that Enterprise Frontier Safeguards (beta) sends for your team to investigate. To see what the session did:

1. Use a Developer API key that can view sessions in the Safety Case's workspace.
2. List the session's events.
3. If the session has threads, list each thread's events too.

Then read through the whole session. Events aren't a complete record of Claude's input and output, so the flagged content might not appear in them at all. A search that turns up nothing in the final steps therefore doesn't show that the Safety Case is mistaken.